Should the one-time installation credential be kept around for future certificate refreshes? An engineer at a podcast network, whose episode-planning server has just been linked to claude.ai, is inclined to save it.

It should be revoked. With the **Setup token** option of a Claude Enterprise MCP tunnel, the setup component uses an Owner's setup token to add its certificate authority (CA) to the tunnel through the tunnel certificate API, which is in beta. Until that token expires or is revoked, whoever holds it can add a CA to the tunnel or revoke one. A running install has no use for it, and neither do certificate renewals.

As soon as setup passes, ask an Owner (Owner or Primary Owner) to revoke it under **Setup tokens** on the tunnel's page. Follow up by comparing CA fingerprints with the page's **Certificates** list, because a CA that the token added stays in place.